A freelance backend developer has read plenty of secondhand tips about AI coding tools. He would rather see how the tool's own builders work, and he has a few questions that the tips never settled.

The Claude Code webinar series from Anthropic offers three things that fit his situation. Attendees walk through workflows that the Claude Code team actually uses, so the practices come from the team behind the product. They hear about new releases from the people who shipped them. They also get direct answers to their questions. To take part, he registers for the series, headlined "From manual coding to multi-agent orchestration," and brings his list of open questions to the sessions.